**Looking up the runs of deployments in the Claude API beta**

Someone who wants to inspect deployment runs in the Claude API beta uses a path of their own, placed directly under `/v1` and spelled with an underscore. Calling `GET /v1/deployment_runs` produces the list, and `GET /v1/deployment_runs/{deployment_run_id}` retrieves one run by its ID. Neither path contains a deployment ID. The beta reference gives the calls the names List Deployment Runs and Get Deployment Run.